# Design effectiveness compared with operating effectiveness

SOX Section 404, as described by the audit-support skill in the finance plugin of Anthropic's knowledge-work-plugins repository, requires management to assess the effectiveness of internal controls over financial reporting (ICFR). Three steps come before testing: scoping of significant accounts and relevant assertions, assessment of the risk of material misstatement in each significant account, and documentation of the controls that address each risk. Testing is the fourth step, and it covers two qualities of key controls.

| | Design effectiveness | Operating effectiveness |
|---|---|---|
| Question | Is the control properly designed to prevent or detect a material misstatement in the relevant assertion? | Did the control actually operate as designed throughout the testing period? |
| Method | Walkthroughs | Inspection, observation, re-performance, inquiry |
| Checks or requirements | The control is placed at the right point in the process and addresses the identified risk | Sample sizes are sufficient to support a conclusion |
| Timing | At least annually, or when processes change | Must cover the full period of reliance |

A walkthrough, in the skill's usage, traces a transaction end-to-end through the process. Among the requirements the skill sets out, sample size is attached to operating effectiveness.

Two steps follow testing. Evaluation assesses whether any deficiencies exist and how severe they are, and reporting documents the assessment along with any material weaknesses. The skill states that it offers no audit or legal advice and that qualified financial professionals should review the workpapers and assessments.